On a cloud platform, calls to Claude Opus 5.6 may fail with a 400 until 30-day data retention is turned on, while Claude Opus 5.5 and Claude Sonnet 5.6 are free of any such condition. The error is the one that Fable 5/5.1/5.2 and Mythos 5/5.1/5.2 produce when data is kept for less than 30 days: "In order to access this model, your organization or workspace must have data retention enabled." An organization avoids it under zero data retention (ZDR) only if Anthropic has authorized it to use Claude Opus 5.6 that way.